"Is it only text, or does it actually do things?" asks Hideo, an accountant, before he adds a package that a friend recommended for Claude. The package is a Claude plugin, and the answer depends on its parts.

Skills and commands are instructions that Claude follows. Connectors reach outside services using the account Hideo connects. Three kinds of parts also run code:

* **Agents and hooks** can run commands on his computer when Claude Code runs there, and in Cowork sessions on his computer.
* **A local connector** runs a program on a machine, such as his computer or one in the cloud.
* **A mod** runs inside Claude Code and can change what it does and shows.

If the plugin is listed on the plugins page (claude.ai/customize/plugins), Hideo can select it and read what it contains before selecting **Add**.